Work that is mostly writing and running code, data that comes in structured form, and a feedback loop supplied by a backtest on historical data: these three traits describe quantitative research at investment firms. Because of them, quant research is described as a natural fit for Claude Code in "The AI Investment Firm", a guide published by Anthropic.